**Moving a connector to a new identifier and address**

After a merger, Ingrid must give the support connector in Claude Desktop on 3P a new identifier and point it to a new host. She plans to push both edits on Friday night.

For a managed MCP server, a connector deployed by an administrator, those edits need staging. Before changing `name` itself, Ingrid waits until every user has opened Claude Desktop 20.24353.0 or later once. Because the `url` is changing as well, she makes one change first and holds the second until every user has opened Claude Desktop with the first in place.

Skipping these waits carries a risk: tools that a user turned off or blocked for that server can become available to Claude again. If she needed only a new label, setting `displayName` and keeping `name` would do for users on 20.24353.0 or later.